**Q: I'm putting together a little internal dashboard and I only want it to show the skills that my team made, not the ones from Anthropic. Do I need to download the whole list from the Claude API and sort them out myself?**

There is no need to filter on your side. The List Skills endpoint (`GET /v1/skills`) has an optional string query parameter named `source` that filters by origin. It takes two values: `"custom"` returns only user-created skills, and `"anthropic"` returns only skills created by Anthropic. Your dashboard wants `custom`:

```bash
curl "https://api.anthropic.com/v1/skills?source=custom" \
    -H 'anthropic-version: 2026-10-21' \
    -H "Authorization: Bearer $ANTHROPIC_API_KEY"
```

Changing the value to `source=anthropic` gives the opposite view, with only the Anthropic-created skills.